An escape-room hint bot talks to Claude through Amazon Bedrock's Converse API. Once players unlock the second room, the developer pastes "new rules from the game master" into the next player message, and dislikes mixing the two voices.

With the Converse API, system instructions have one place: the top-level `system` parameter. It suits the bot's standing rules, such as tone and how much to reveal.

Adding system instructions partway through a conversation requires a different API on the same `bedrock-runtime` endpoint, InvokeModel. There, mid-conversation system messages let a `role: "system"` message sit within `messages`, so the second-room rules can appear where the players earned them.

Before switching, the developer should check the model. The feature is available on select models only and is not available on Claude Sonnet 5. An unsupported model has to use the top-level `system` field.